**Q: In Zoom's authorization code flow, I assumed I post the code back to the same authorize URL the user was sent to. Is that how it works?**

No, the flow has two different endpoints. The zoom-oauth skill, the authentication reference in the partner-built Zoom plugin in anthropics/knowledge-work-plugins, says to use `https://zoom.us/oauth/authorize` for consent but `https://zoom.us/oauth/token` for token exchange. The authorize URL is where you redirect the user so that they can sign in and grant your app permission. Once Zoom has sent the authorization code back to your redirect URI, your app posts that code to the token URL, and the access token comes from there.